Complex reasoning, a difficult coding problem or an ordinary agentic task generally needs Claude to use whatever tokens excellent results require: that is `high` effort on Claude Platform. Agentic or coding work lasting beyond 30 minutes, with millions of tokens budgeted, points to `xhigh`. The deepest possible reasoning and most thorough analysis, bounded by nothing except the output token limit, points to `max`. All three are values of the effort parameter. The last two are unavailable on some models, and recommendations for a particular model override this general mapping.